A developer who wants Claude to reason about which tool fits a request, and then about what the tool's output means, does not have to choose between reasoning and tool calling. The Claude API lets both run in the same Messages API request. The request sets the `thinking` parameter, for example `thinking: {"type": "adaptive"}`, and lists tool definitions in `tools`. This pairing is called thinking with tool use, and it covers both tool selection and results processing.